**Q: We've already sized and budgeted a project on Claude Fable 5. If we get approved for Claude Mythos 5, do I redo all those numbers?**

No. Claude Mythos 5 and Claude Fable 5 are the same model, and their specifications and pricing match. Figures you worked out from the 1M-token context window, the 128K max output, or the $10 input and $50 output price per million tokens carry straight over.

The difference is in who the model is offered to and for what purpose. Claude Mythos 5 is offered for defensive cybersecurity work, and only organizations verified through Anthropic's verification programs, such as the Cyber Verification Program, can use it. Approval is the step that changes, along with the model ID, which is `claude-mythos-5` on the Claude API.